**Microsoft 365 access and sign-in settings in Claude Desktop v1.12603.1 for third-party deployments**

Claude Desktop's release notes group the changes for third-party deployments under the label 3P. Administrators control these deployments through managed configuration keys and the Setup window. Version 1.12603.1, released on 2026-06-11, brought them a new connector and two changes to sign-in.

The connector was the built-in Microsoft 365 connector. An administrator configured it from the server presets in the Setup window, and each user then signed in through a browser. Once signed in, Claude could search and read that user's Microsoft 365 mail, calendar, OneDrive and SharePoint. The access it requested was read-only by default. An administrator who wanted wider coverage could grant additional read scopes, Teams channel messages and meeting transcripts being two examples, through the scope setting of the managed server entry. A week later, v1.14271.0 (2026-06-18) removed the Beta label from the connector's presets.

The first sign-in change was a deprecation. The value `"sso"` for the `inferenceGatewayAuthScheme` key was deprecated in favor of setting `inferenceCredentialKind` to `"interactive"`. The release did not break deployments that still used `"sso"`: they kept working and logged a deprecation warning.

The second was a new key, `inferenceVertexOAuthLoginHint`, for deployments that sign in to Vertex AI. It pre-filled the Google account chooser. The key was aimed at organizations federated to a third-party identity provider, whose users then landed on the right account automatically.